# Code review: a Compliance API catch-up job that feeds a SIEM

This pseudocode job reads the Claude Compliance API Activity Feed and forwards records to a security information and event management (SIEM) system.

```text
page = GET /v1/compliance/activities?before_id={stored_cursor}&limit=5000
for activity in page.data:
  join_on(activity.actor.email_address)
persist(page.first_id)
```

**One request is treated as caught up.** With `before_id`, the page returned is the one adjacent to the cursor. If `has_more` is `true`, the newest activities, from this page's `first_id` up to the present, have not been fetched, and they stay unread until the loop finishes or the job runs again. Loop until `has_more` is `false` and persist the cursor only then.

**`first_id` is saved without a null check.** Advance the cursor only when `page.first_id` is not null.

**Actor fields are read blindly.** `actor.type` is the discriminator that says which kind of actor a record has. `actor.user_id` and `actor.email_address` are present when it is `user_actor`. Actor types such as `anthropic_actor` and `scim_directory_sync_actor` lack `actor.ip_address` and `actor.user_agent`, so any later use of those fields needs the same check.

**Email is the wrong primary key.** Join on `user_id`. It is opaque and stable, matches across all Compliance API endpoints and activity payloads, and stays the same when a user's email or display name changes.

Revised version:

```text
cursor = stored_cursor
loop:
  page = GET /v1/compliance/activities?before_id={cursor}&limit=5000
  store(page.data)
  for activity in page.data:
    if activity.actor.type == "user_actor":
      join_on(activity.actor.user_id)
  if page.first_id is not null:
    cursor = page.first_id
  if not page.has_more: break
persist(cursor)
```

No cursor reset is needed after key rotation, because Activity Feed cursors survive it.